**Q: Our team lives in Slack, and it'd be great if the agent could ping a channel with what it's up to. Is there an event I can listen to for status updates?**

Use the `Notification` hook in the Claude Agent SDK. A hook is a callback function that runs your code when an agent event happens, and `Notification` fires on agent status messages. Sending those updates to Slack or PagerDuty is a typical use: your callback holds the code that posts to the service.

`Notification` is available in both the Python and TypeScript SDKs. If you add a matcher, the optional filter pattern on a hook, it is tested against the notification type for this event and not against a tool name.